**Q: A tutorial I followed starts the model's reply for it by putting an opening brace in a final assistant message. On Claude Haiku 5.5 I just get an error. Did I copy it wrong?**

Your copy may well be accurate, because the technique itself fails on this model. Writing the start of the reply as a final assistant message is called assistant message prefill, and it returns an error on Claude Haiku 5.5. It is one of the breaking changes from Claude Haiku 4.5.

For Claude Haiku 5.5, the `messages` array must end with a user turn. Delete the trailing assistant message that holds the brace, so that the last entry in `messages` is the user's. Check any helper code that appends a partial assistant turn automatically, since it triggers the same error.